Project sharing on Claude Team and Enterprise plans lets several reviewers work from the same files, such as a legal team's playbook. Can edit should be limited to the people who maintain that playbook, since editors can also change who has access. Everyone a project is shared with can open its files, so counterparty drafts should stay out of the project files and be attached to individual chats.